A knitting-pattern helper on Claude Haiku 5.5 is about to change how it condenses long chats so that Claude's earlier reasoning survives. Its developer plans to invent a few test prompts and skim the replies.

Under preserved thinking on the Claude API, `thinking` blocks stay valid only if nothing before them is edited, and some fixes toward that goal also change model behavior. Those fixes need an eval, safety fixes aside; until one exists they are tagged *needs an eval*. Invented prompts are not the recommended basis. A minimal eval starts from a frozen set of 20-30 real conversations taken from the capture, the recorded traffic already used to measure breaks. The set stays fixed across runs. Each conversation then gets a cheap judgment, and a runner reports the pass rate beside the share of conversations that broke.